# Worked example: tracing requests through a lazy-authentication gate

Lazy authentication defers a Claude connector's OAuth sign-in until a protected tool is called. Anthropic's example MCP server (TypeScript, Express, `@modelcontextprotocol/sdk` over Streamable HTTP) classifies each request with this function:

```ts
const PROTECTED_TOOLS = new Set(["get_my_orders"]);

function callsProtectedTool(body: unknown): boolean {
  const messages = Array.isArray(body) ? body : [body];
  for (const msg of messages) {
    if (
      msg &&
      typeof msg === "object" &&
      (msg as { method?: unknown }).method === "tools/call"
    ) {
      const name = (msg as { params?: { name?: unknown } }).params?.name;
      if (typeof name === "string" && PROTECTED_TOOLS.has(name)) {
        return true;
      }
    }
  }
  return false;
}
```

The `POST /mcp` handler extracts and validates the bearer token into `authed`, then tests `!authed && callsProtectedTool(req.body)`.

**No token, `initialize` or `tools/list`.** The method isn't `tools/call`, so the function returns `false` and the request continues to the SDK.

**No token, `tools/call` for `list_products`.** The name isn't in the set, so this public call also goes through.

**No token, `tools/call` for `get_my_orders`.** The test is true. The handler sends the refusal and returns before it creates the `StreamableHTTPServerTransport` or calls `transport.handleRequest(req, res, req.body)`; returning any later would turn the refusal into a `200` tool result. Claude receives a response of this form:

```http
HTTP/1.1 401 Unauthorized
WWW-Authenticate: Bearer error="invalid_token", error_description="Authentication required for this tool", resource_metadata="https://example.com/.well-known/oauth-protected-resource/mcp", scope="orders:read"

{"error":"invalid_token","error_description":"Authentication required for this tool"}
```

The status and header do the signaling, and the body is merely advisory.

**No token, an array of messages.** One protected call anywhere in the array is enough to return `true` and draw the `401`.

**Valid token.** Once the user has one, it accompanies every request, public or protected. `authed` is true and the gate stays out of the way.